**Analyses are no longer checked automatically after the move**

Users of the standalone Claude Science app who had automatic checks enabled will find them off in Claude until they switch them back on. Running the Reviewer on demand remains possible in the meantime. Turning on the automatic version consumes usage more quickly, triggers only at the end of an analysis, and on Team and Enterprise depends on the admin allowing it. A chat added from the app may not trigger it, in which case a new chat is the fix. The setting is called auto-review.